`platform.claude.com/data-controls/retention` is the Claude Console's Data retention page, and on Claude Platform on AWS it hosts both Console steps for customer-managed encryption keys (CMEK). **Encryption keys** is where an AWS KMS key is added; if that section is missing, select **Organization** in the dropdown at the top. **Encryption key**, in the singular, is where a key is attached after you select a workspace in the same dropdown. The attachment can't be undone.